The head of operations at a hotel booking service accepts an agent investigating incidents, but wants its freedom to depend on how abnormal the numbers are, with the limits written where the team can review them.

In the monitoring loop of Claude Academy's AI-native SDLC playbook, response tiers do this. They live in version-controlled config, bands.yaml, and are keyed to σ, the metric's standard deviation above its mean:

```yaml
tiers:
  1sigma: { action: log }
  2sigma: { action: diagnose,
            tools: "Read,Grep,Bash(gh run view *)" }
  3sigma: { action: propose,
            routes: [pull_request, runbook:rollback-deploy] }
```

At 1σ the detection script only logs. At 2σ it invokes Claude read-only to diagnose, and a slow-drift rule counts as this tier. At 3σ Claude may act, but only by opening a PR into the review gate or triggering a pre-approved runbook.